**`artifact_install_as_app_enabled` and `artifact_app_permissions_enabled`**

In a `ClaudeOrganizationSettingsUpdated` activity from Anthropic's Compliance API (`GET /v1/compliance/activities`), `artifact_install_as_app_enabled` is a boolean update for the setting that lets members install artifacts as apps in Claude Desktop. A related update, the `ArtifactAppPermissionsEnabled` object with type `artifact_app_permissions_enabled`, covers the setting that lets installed artifact apps ask members for desktop features, such as notifications and keyboard shortcuts.

```json
{
  "type": "artifact_install_as_app_enabled",
  "current_value": true,
  "previous_value": false
}
```